**Keeping the wrong reply from going live**

When a business owner approves several public review replies in a single batch, the wrong reply can end up posted. To prevent this, each drafted response should appear beside the customer review it addresses, and nothing is posted until the owner has said yes to that individual draft. This one-by-one approval is an instruction to Claude in review-reputation, a skill in Anthropic's Small Business plugin.